A developer who wants to suggest a change to the documentation for Anthropic's Python library is asked to open an issue. Those documentation pages are hosted at platform.claude.com/docs/en/api/sdks/python. Both the address and the instruction come from the contributor guide, CONTRIBUTING.md, in anthropics/anthropic-sdk-python, the GitHub repository of the Anthropic SDK for Python.